**Q: How do adverse events get picked up under Anthropic's clinical trial protocol skill, and how long does a site keep tracking one?**

Subsection 8.3.4 names four routes. Adverse events (AEs) are assessed at each study visit per the Schedule of Activities, reported continuously by participants between visits, volunteered by participants, and elicited by the investigator asking, "Have you had any health problems since your last visit?"

An AE is followed until it resolves, stabilizes or is judged unlikely to resolve, as with a chronic condition. If it is still ongoing at study completion, follow-up continues until resolution or for at least 30 days after the last dose. Serious adverse events are followed until resolution or stabilization.